**My script launches Claude Code with `--setting-sources` to skip some settings files. I'm assuming the sandbox credential protections in those skipped files stay intact?**

Only partly, and it depends on which file you exclude. `sandbox.credentials` entries protect files and environment variables from sandboxed commands, using `deny` (hide or remove) or `mask` (substitute a placeholder).

If you exclude project or local settings, none of the entries from that file apply.

Excluding user settings gives a mixed result. The `deny` entries continue to apply, and file masks turn into read blocks. Variable masks are dropped, however, so sandboxed commands see the real value of any environment variable that your user settings had masked.